**Declaring the browser tool family with one nameless entry**

Making the browser tool family available in a beta Claude Messages API request takes a single item in `tools[]`. Bash entries need `name: "bash"` and code execution entries need `name: "code_execution"`, but this item carries no `name` at all. It may optionally include `configs` for per-member overrides and `cache_control`. The item is the browser toolset, identified by `type: "browser_toolset_20260801"`, shown here beside a named tool.

```json
"tools": [
  {"type": "bash_20250124", "name": "bash"},
  {"type": "browser_toolset_20260801", "configs": {}}
]
```